**I use my Admin API key for organization calls, so I assumed it would work for listing a service account's workspaces too. Is that right?**

No. List Workspaces For Service Account (`GET /v1/organizations/service_accounts/{service_account_id}/workspaces`), a beta organization endpoint of the Claude API, does not accept Admin API keys. It requires an OAuth access token that has the `org:admin` scope. There are two ways to get such a token. One is to log in with that scope:

```bash
ant auth login --scope org:admin
```

The other is a workload identity federation (WIF) rule. Whichever route you take, send the token in the `Authorization: Bearer` header of the request.